Andre operates a small gym and relies on a tool that does not appear among the accounting, mail, payment and payroll systems his payroll planning supports. He wonders whether it can be part of the flow.

The plan-payroll skill in Anthropic's Small Business plugin describes its named connectors as "the tested paths, not a wall." When an owner wants the flow to use a tool that is not connected or listed, the skill has Claude offer `build-connector`. That skill checks the connector directory first and otherwise connects through Zapier. It never hand-builds against a raw API.

After the connection exists, Andre's tool joins plan-payroll like any other optional connector. The same approval gates apply to it, so reminders remain drafts until he approves them, and he still submits payroll himself.